A backend developer at a small logistics company spends her days editing application code and the configuration files that define her servers. She worries about three things: insecure code patterns, passwords or tokens left in files, and badly configured infrastructure. She works in Claude Code and wants one tool that looks for all three.

Aikido Security, a plugin for Claude Code listed in the Claude plugin marketplace, covers those areas. It detects SAST vulnerabilities (SAST stands for static application security testing, which examines source code), exposed secrets, and Infrastructure-as-Code (IaC) misconfigurations. IaC means infrastructure defined in files, like her server configuration. The scanning is powered by the Aikido MCP server, and it applies to code that she writes or modifies. Her three concerns match the plugin's three categories of detection.